`OnInMeeting()` is the first handler in the complete breakout room workflow that the partner-built Zoom plugin for Claude gives for the Zoom Windows Meeting SDK. It makes one call, `SetupBreakoutRoomListener()`, which sets up the breakout room listener. After that it waits for the role callbacks, the notifications through which the application receives breakout room roles such as Creator or Attendee.

```cpp
void OnInMeeting() {
    // Set up listener first
    SetupBreakoutRoomListener();
    
    // Wait for role callbacks...
}
```